A librarian at a town historical society has set up a question-answering tool over old council minutes. Searches keep missing passages such as "the motion was carried and work began that spring", because nothing in that snippet says which motion or which year.

Her trouble comes from how traditional retrieval-augmented generation (RAG) works. Documents are typically split into smaller chunks for efficient retrieval. That approach works well for many applications, but it can cause problems when individual chunks lack sufficient context, as her snippet does.

The Claude Cookbooks guide "Retrieval Augmented Generation with Contextual Embeddings", in the `capabilities` directory of anthropics/claude-cookbooks, teaches a technique for this case. Contextual Embeddings solve the problem by adding relevant context to each chunk before embedding it. The order matters: the context is added first, and the chunk is embedded afterwards.